**Total beginner with Google Cloud here. There seem to be two flavors of Claude there. I want an agent whose thoroughness I can tune, so does it matter which one I choose?**

It matters if you build on Managed Agents. The tuning control is called effort, and it sets how many tokens Claude spends when responding. Claude Models on Google Cloud (Anthropic managed) is the only one of the two offerings that lists effort for Managed Agents, and it covers the same 18 models there as on its Messages API list. You set `effort` on the agent's model object or in a session's model override.

Claude Models on Google Cloud (Google managed) lists effort for the Messages API alone, where you set `output_config.effort` on each request.